Claude comes in four models: Fable, Opus, Sonnet and Haiku. The model menu in Claude lists them in that same order, with Fable first and Haiku last. Three things set the models apart: how capable each one is, how fast it responds, and how much of a user's usage limit it consumes. Not everyone has all four, because the models a person can choose depend on their Claude plan and, at work, on what an admin makes available.